**Invoicing through conversational reporting in one platform**

An accounting team at a high-growth tech company may need to issue invoices, handle billing, account for revenue and produce financial statements. Those four functions sit alongside a fifth, AI-powered conversational reporting, in the Claude-powered platform from Campfire. Anthropic's case study names all five when it describes what the accounting software provider's platform includes.